`enumNames` is a non-standard property that SEP-1330, a Model Context Protocol (MCP) proposal created 2025-08-11, marked as legacy. In the legacy single-select elicitation enum with titles, `enum` holds the values and `enumNames` holds their display names.

```json
{
  "type": "string",
  "title": "Color Selection",
  "description": "Choose your favorite color",
  "enum": ["#FF0000", "#00FF00", "#0000FF"],
  "enumNames": ["Red", "Green", "Blue"],
  "default": "#00FF00"
}
```

Here `default` is a value from `enum`. The proposal recommends `TitledSingleSelectEnumSchema` instead and says the legacy interface will be removed in a future version. SEP-1330 is a historical record, and the current specification is authoritative.